**I've been avoiding prompt caching on Claude because I assumed it dumbs down answers, the way turning down effort does. Aren't they both just ways of paying less for less?**

No, they belong to different categories of Claude Platform cost lever. Prompt caching is a free win: it cuts spend on repeated context and leaves quality untouched, so there is no quality reason to avoid it. Effort is a tradeoff: lowering it gives up some intelligence in return for lower latency and cost on the same model. If you picture a cost-to-intelligence frontier, caching moves a workload toward that frontier, while effort moves it along the frontier. Anthropic recommends caching for any workload, and lower effort when costs are too high but quality is fine.